A dental practice manager asks for production figures every month and then worries about the follow-up: is there some extra command to learn so the report actually repeats?

There isn't. In the report-builder skill of Anthropic's Small Business plugin, scheduling is a property of the skill itself, and no separate command is needed. Cadence (one-off, weekly, monthly or quarterly) is part of the report's spec, which Claude saves with the definition.

If the owner asked for a cadence, the skill tells Claude to confirm it in a single line. Its example reads: "Saved. I'll run this the first Monday of each month." The practice manager states the rhythm when describing the report, and a confirmation of that kind tells her it has been recorded.